**Q: I assumed my hooks and wrapper for Claude Code self-hosted sessions get uploaded and run somewhere on Anthropic's side. Where do they really execute?**

They execute on your side. In Claude Code self-hosted environments (public beta on Team and Enterprise plans), wrapper scripts and hooks are executable files on the runner host, meaning the machine where you deploy the runner process that executes cloud sessions. That host runs Linux or macOS. So a wrapper such as `/etc/claude/session-wrapper.sh` has to exist on the runner host as an executable file. Anthropic's example wrappers and hooks assume a POSIX shell.